**Returning Claude's thinking when tools and extended thinking are combined**

An application that uses tools together with extended thinking in the Claude Messages API has to send Claude's thinking back to the API. The blocks go back unedited, in the exact form they arrived. Each one contains a value that lets the API verify Claude produced it, and this value is opaque: code should preserve it and make no attempt to parse it or read meaning into it. The block has `type: "thinking"`, the readable text is in its `thinking` field, and the verification value is its `signature`.